**Three consequences of a pinned `tools` array**

A pinned `tools` array on an `mcp_toolset`, the object that configures one Model Context Protocol (MCP) server in a Messages API request, has three effects in the MCP connector (beta):

1. The API doesn't ask that server for its tools.
2. The response has no `mcp_tool_listing` block for that server.
3. The toolset consists of exactly the pinned entries, and `default_config` (set-wide defaults) and `configs` (per-tool overrides) are applied to them.

Pinning requires `mcp-client-2026-09-15` or `mcp-client-2026-11-21`.